`extra_body` is an argument in the `anthropic` Python SDK 1.x whose contents are merged into the request JSON as-is. It is the way to keep `temperature`, `top_p` or `top_k` now that 1.x methods reject them as keyword arguments.

```python
client.messages.create(..., model="claude-sonnet-4-6", extra_body={"temperature": 0.2})
```

Three conditions must all hold: the code sends API version `2023-06-01`, the pinned model accepts the parameter (Claude Sonnet 4.6 does), and the code visibly depends on the setting, as with a documented determinism requirement or an A/B test on temperature. Otherwise the parameter should be deleted.